**Q: Snowflake SQL API v2: which `type` do I give a bound number, string, blob or flag? And how do I batch an insert?**

A binding supplies the value for a `?` placeholder, and the value is always a string. The snowflake-api skill in Anthropic's claude-tag-plugins repository lists these types for non-temporal values:

- `FIXED`, for INTEGER/NUMBER, takes a decimal string.
- `REAL`, for FLOAT, also takes a decimal string.
- `TEXT`, for VARCHAR, takes the raw string.
- `BINARY`, for BINARY, takes a hex-encoded string.
- `BOOLEAN`, for BOOLEAN, takes `"true"` or `"false"`.

For a batched `INSERT ... VALUES (?)`, use an array binding, in which `"value"` is a JSON array of strings:

```json
"bindings": { "1": {"type": "TEXT", "value": ["foo", "bar"]} }
```